**Q: I'm guessing I have to memorize the slash commands and type the right one every time I use the Miro plugin for Claude Code. True?**

That isn't required. The Miro plugin for Claude Code includes custom skills with names such as `/miro-browse` and `/miro-diagram`, but you don't have to pick one yourself. First connect your Miro workspace. After that, share a board URL and describe what you need in natural language, and the right skill loads automatically. A request such as "Create a flowchart for the login flow" is one of the examples on the plugin's marketplace listing. The plugin also handles authentication, permissions and board formatting automatically.